**Timeline: a page-severity finding that nobody answers**

This sequence follows the escalation policy that the oncall-setup skill in Anthropic's oncall-kit repository has a team define during Phase 2 (Interview). It assumes the team accepted the suggested timeout of 15 minutes.

**Minute 0.** Claude posts a page-severity finding and @-mentions the routed owner. If the finding can't page, because no `pager` is bound in `STACK.md` or the page call fails, the fallback recorded in `ONCALL.md` applies. The team chose it in advance from three options: @-mention the escalation group in the on-call channel, post to a designated always-watched channel, or hold for the morning log, which is sane only for teams with no off-hours expectations. A fallback is never invented mid-incident. The skill has Claude warn beforehand that Slack @-mentions don't penetrate Do-Not-Disturb, so an @-mention fallback is business-hours-grade coverage.

**Minutes 0 to 15.** A bot posts and more alerts arrive. Neither is an acknowledgment, and passive emoji would not be one either. An ack is an explicit affirmative from a human: "ack", "on it", or the team's designated reaction.

**Minute 15.** With no ack, Claude escalates to the handle the team named. The human sets both the clock and the ladder; had the team given no answers, the kit's Claude would never re-ping on its own.

**Escalation also unacked.** The terminal step runs. The ladder must end somewhere deliberate: a repeat-page via the pager's escalation policy, a wider channel post, or an explicitly accepted "unattended until morning" posture.

No step includes a fix by the agent. Under the kit's read-only contract it never changes the state of any monitored system, and its only outputs are messages, log entries, proposed PRs and pages. There is no allowlist to configure, and teams wanting automated mitigation should design it separately, outside the kit's scope, on an accountable human identity.